**Q: How does the support agent's page get a token for Zoom Cobrowse?**

In the customer support co-browsing guide of the partner-built Zoom plugin (in the `anthropics/knowledge-work-plugins` repository), the agent portal requests it from your own backend. It sends a POST to the app's `/cobrowse-token` endpoint, the route on your authentication server that signs JWTs. The body carries `role: 2`, which marks the caller as an agent (1 means customer), along with a `userId`, the agent's `userName` and the `caseId`:

```javascript
const response = await fetch("/cobrowse-token", {
  method: "POST",
  headers: { "Content-Type": "application/json" },
  body: JSON.stringify({
    role: 2,
    userId: "agent_" + Date.now(),
    userName: getAgentName(),
    caseId: caseId
  })
});

const { token } = await response.json();
```

The example builds the user ID from the prefix `agent_` and the current timestamp.